The status page for a language-learning chatbot is supposed to show where the company's Claude telemetry gets exported, but the call behind it is refused. The developer has checked the policy twice: the action name is spelled correctly, and the `Resource` is the ARN of the chatbot's workspace.

The ARN is the cause. On Claude Platform on AWS, telemetry destination actions are account-scoped, meaning they belong to the account as a whole, and a workspace ARN on them has no effect. The only two exceptions are `AddTelemetryDestinationWorkspace` and `RemoveTelemetryDestinationWorkspace`, which apply to the workspace in the route. For the remaining actions, the statement needs `Resource: "*"`:

```json
{
  "Effect": "Allow",
  "Action": [
    "aws-external-anthropic:ListAccountTelemetryDestinations",
    "aws-external-anthropic:GetAccountTelemetryDestination"
  ],
  "Resource": "*"
}
```

With this statement, the status page's role may list destinations and read each one by ID.